**`context_window.used_percentage` and bar color thresholds**

`context_window.used_percentage`, a field in the session JSON that Claude Code sends to status line scripts on stdin, decides the color of the context bar in the multi-line example. The status line is the customizable bar at the bottom of Claude Code. The example script colors its context bar green under 70%, yellow from 70 to 89%, and red at 90% or more. In the Bash version, `PCT` holds the field's value as an integer:

```bash
if [ "$PCT" -ge 90 ]; then BAR_COLOR="$RED"
elif [ "$PCT" -ge 70 ]; then BAR_COLOR="$YELLOW"
else BAR_COLOR="$GREEN"; fi
```